**`Unknown command` from `/teleport`, `/remote-env`, or `/web-setup` on older Claude Code**

On Claude Code releases earlier than v2.1.268, a user whose organization had turned off `allow_remote_sessions` got `Unknown command` after submitting `/teleport`, `/remote-env`, or `/web-setup`. These commands depend on cloud sessions. From v2.1.268 on, they give the actual reason, using the same text you get when you try to create a cloud session from the terminal: `Cloud sessions are disabled by your organization's policy.`